Context windows don't shrink or grow on Claude Models on Google Cloud (Anthropic managed), the Claude API that Anthropic runs and customers reach through a Google Cloud project. Whatever size a given Claude model has on the Claude API is the size it has on this offering. The limit is stated per model, so the number to look up is the one for the specific model being called.